An IT generalist at a law office wrote a small HTML page for use inside Zoom and added Zoom's library with a script tag. The page fails with "SyntaxError: redeclaration of non-configurable global property", and he cannot see what he declared twice.

The cause is how the Zoom Apps SDK behaves when loaded from the CDN at `https://appssdk.zoom.us/sdk.js`: it defines `window.zoomSdk` globally. Declaring `let zoomSdk` in his own script collides with that global. The zoom-apps-sdk skill in the Zoom plugin of Anthropic's knowledge-work-plugins repository marks this as critical, and its fix is a different variable name:

```javascript
// WRONG - causes SyntaxError in Zoom's embedded browser
let zoomSdk = null;
zoomSdk = window.zoomSdk;

// CORRECT - use different variable name
let sdk = window.zoomSdk;
```

The conflict applies only to the CDN approach. Importing `@zoom/appssdk` from npm creates a module-scoped variable and avoids it.